"Cannot GET /webhook" is a message that the Zoom plugin's Team Chat webhook guide (anthropics/knowledge-work-plugins) describes as normal. It appears because a browser sends an HTTP GET request, whereas a Zoom chatbot webhook is an HTTP POST. The guide advises testing the endpoint with a POST request or through Zoom itself. Its own POST test uses curl, and is expected to fail signature verification:

```bash
WEBHOOK_BASE_URL="http://YOUR_DEV_HOST:4000"

curl -X POST "$WEBHOOK_BASE_URL/webhook" \
  -H "Content-Type: application/json" \
  -d '{"event":"test"}'
```